**We have Legacy ZDR. I figured the API would reject anything that stores data, so if my Files API upload went through, it must be covered?**

A successful request doesn't show coverage. Under Legacy zero data retention (ZDR), the Claude API lets requests to ineligible features through unless the feature eligibility table states otherwise for that feature. Such features are stateful by nature: the Files API stores your files, the Batch API stores your jobs, and code execution runs in persistent containers. Using one takes that specific data outside your Legacy ZDR arrangement, and the feature's own documented policy governs it. Uploaded files, for instance, stay until you delete them or they reach their configured expiration.